**Graying out the send button at the right times**

A concert promoter's planning tool lets staff message an agent that compares venue offers. Now and then a message fails with HTTP 400, and the developer wants to disable the input before that happens.

Two session states in Claude Managed Agents (beta) explain these refusals of a `user.message`, and both appear as the `stop_reason` on `session.status_idle`:

- **`budget_reached`:** The session has hit its budget. Messages return 400 until the budget is raised or removed.
- **`requires_action`:** A tool call waits on the client. The tool answers the waiting calls first and sends the message afterward. A session with async tools is the exception, since it can accept a message while calls are open.

The tool can track the latest idle's stop reason and replace the text box with "Raise budget" or "Answer pending request" as appropriate.